**Q: My plugin passes the validate command locally, so it'll pass validation in Anthropic's directory portal too, yes?**

Not necessarily. The command catches formatting and structure problems, which makes it the right first step before you submit. Run it in your terminal from the folder that contains the plugin folder:

```
claude plugin validate ./<plugin-folder>
```

The **Validate** step in the developer portal at claude.ai/directory/manage runs more checks than the command does, so a clean local result can still be followed by findings in the portal. The directory's checks look at `plugin.json`, the README, the license, and the rest of the plugin folder. Working through the plugin pre-submission checklist before you open the portal shows you what those checks look for.